Suppose a household member holds a power of attorney on an account the advisor has not confirmed, and a search of the custodian's records by name brings it up. The account has a tie to the household, yet it stays out of the household's figures and documents for now. The place to raise it is Claude's reply, which states the person's role and asks if the account belongs in the review. A yes from the advisor adds it to the confirmed accounts. Anthropic's Claude for Financial Advisors plugin specifies this in `account-only-systems.md`.